A workspace ID, a project and Google Application Default Credentials are what the Anthropic Java SDK reads from the environment for Claude Models on Google Cloud (Anthropic managed). The first two come from `ANTHROPIC_GOOGLE_CLOUD_WORKSPACE_ID` and `ANTHROPIC_GOOGLE_CLOUD_PROJECT`. `GoogleCloudBackend.fromEnv()` reads all three, and `GoogleCloudBackend.builder()` also creates the backend, which is in beta. The Google managed offering uses `VertexBackend` instead. For the Anthropic managed one, the dependency is `com.anthropic:anthropic-java-google-cloud`:

```kotlin
implementation("com.anthropic:anthropic-java:3.27.0")
implementation("com.anthropic:anthropic-java-google-cloud:3.27.0")
```